`CLAUDE_CODE_BG_TASKS_REPORT_RUNNING=1` is how a non-interactive session on Claude Code versions before v2.1.269 holds its running status. From v2.1.269 that behavior is the default: the session keeps reporting a running status to its host past turn end while background work, such as a background agent or a workflow run, is still live. A host that watches the status, like a remote session list, therefore does not announce mid-work that Claude is waiting for input. Background shell commands, such as a dev server, don't hold the running status.

```bash
export CLAUDE_CODE_BG_TASKS_REPORT_RUNNING=1
```